Match recaps for an amateur rugby league come from a shell script that runs Anthropic's `ant` command-line tool with `--base-url` aimed at a small relay. Since the volunteer upgraded `ant` to 2.0.0, the relay complains that no key arrived.

Running the command with `--debug` reveals the cause. The request log used to print `X-Api-Key: <REDACTED>` and now prints:

```text
Authorization: Bearer <REDACTED>
```

Version 2.0.0 of the CLI uses API version `2026-10-21` and sends the key in `Authorization`. Supplying the key another way doesn't help, since a key in `ANTHROPIC_API_KEY` and a key piped to `--api-key-stdin` both follow the new rule. The fix belongs in the relay, which should read the key from `Authorization`. That advice covers any proxy or gateway that `ant` reaches through `--base-url` or the `ANTHROPIC_BASE_URL` variable. The Claude API itself accepts either header.